**C# here: what goes into a tool confirmation, and can I batch a reviewer's decisions?**

*Our reviewer ticks allow or reject on a list of paused Claude Managed Agents calls and hits submit once.*

Batching works: one `events` request in Claude Managed Agents (beta) can carry confirmations for several calls. Each `user.tool_confirmation` event has these fields:

- `type`: `"user.tool_confirmation"`.
- `tool_use_id` (`ToolUseID` in C# and Go): the ID of the paused call's tool-use event, such as `sevt_011CZkZbMpR8aS3Wtv5Yq2Ln`.
- `result` (`Result` in C# and Go): `"allow"` or `"deny"`.
- `deny_message` (`DenyMessage` in C# and Go): text explaining a denial, which the agent receives.

Build one event per row in the reviewer's list, and include only calls whose `evaluated_permission` is `"ask"`. Confirming any other event is rejected with a 400 error.